Where a Zoom web SDK runs relative to the host page gives three choices. It can load directly in the main page, sit in an iframe that shares the page's domain, or sit in an iframe served from another domain. These are called same-origin, iframe (same-origin) and iframe (cross-origin) in Web SDK Embedding, a use-case guide of the partner-built Zoom plugin for Claude.